While reading the `mcp-proxy` log of a Claude Enterprise MCP tunnel after a failed request, you might find `refused inner TLS handshake` or `tls handshake failed`. Either message places the failure in the TLS handshake between Anthropic and the proxy. In the order of diagnosis, that handshake comes after the tunnel client's connection to Anthropic and before the proxy's routing to your MCP server.